**How to fetch swap legs and build a plan with tres-asc845-swap-reprice-skill**

The tres-asc845-swap-reprice-skill, part of the TRES Finance plugin for Claude Code, reprices swap inflows so a clearing account nets to zero. These steps produce the plan.

1. Connect the TRES Finance MCP connector, which the skill requires. Every GraphQL call goes through the `execute` tool of the `user-tres-finance` MCP server. Variable keys and nested input fields must be camelCase: `timestamp_Gte`, not `timestamp_gte`.

2. Fetch the legs in scope with the `subTransaction` query, including these fields:

```graphql
{
  id
  amount
  balanceFactor
  timestamp
  fiatValue
  isManualFiatValue
  belongsTo { id name }
  asset { assetClass { symbol } }
  tx { id identifier classification { activity } }
  flowRule {
    ruleName
    integrationAccount { name value }
  }
}
```

3. Paginate in batches of 50 to avoid timeouts, and save the combined results to a JSON file.

4. Run the orchestrator from the skill's `scripts/` directory. It handles MCP response shapes, the account filter, the preview and the mutation JSON.

```bash
cd "${CLAUDE_PLUGIN_ROOT}/skills/tres-asc845-swap-reprice-skill/scripts" && \
python3 orchestrate_reprice.py \
  --input /path/to/swap_reprice_input.json \
  --account-name "Swaps Clearing Account" \
  --output /path/to/reprice_plan.json \
  --mutations-output /path/to/reprice_mutations.json
```

To filter by ERP account number, use `--account-value` in place of `--account-name`. When the user requested activity filters, add them, as in `--activity-tags SWAP "STAKING LOCKUP"`.

5. Review the results. The script prints a preview to stdout. It writes `reprice_plan.json`, the full plan with per-transaction adjustments, and `reprice_mutations.json`, which holds ready-to-execute `setManualFiatValue` variables.

For lower-level repricing without orchestration, run `reprice_swaps.py` directly; it holds the canonical repricing implementation.